An insurance brokerage's developer creates a new GitHub repository for a quoting calculator, opens it in his browser without trouble, and adds it to the list that Claude can work with. The request is rejected with `400`.

His own access isn't what counts. The Claude Tag API (beta, Claude Enterprise organizations only) returned `repository_not_available`:

```text
an entry names nothing that Claude's GitHub App reaches in a GitHub organization connected in claude.ai; `details.repositories` lists each one
```

An added entry, meaning one absent from the same list in a current read, has to name something that Claude's GitHub App reaches in a GitHub organization connected in claude.ai. The failing entries are listed in `error.details.repositories`. For each of them, he checks two places: the GitHub connection in claude.ai, and the App's installation.